A conference speaker wants to put screenshots of a demo shop into her slides, and the screenshots show photos of an espresso machine and a dog bed. She wonders who owns those photos and whether she has to credit anyone.

The shop is the retail example in the anthropics/commerce-agents GitHub repository, and its product photos live in `examples/retail/storefront-web/public/products/`. According to the `IMAGE-CREDITS.md` file in that directory, every image there is dedicated to the public domain under CC0 1.0 or is a public-domain work. CC0 requires no attribution, and the file lists sources for provenance.

To trace a photo, she finds its file name in the credits table. The espresso machine, `AR-1002.webp`, comes from flickr, by Rawpixel Ltd, under CC0 1.0. The solar system poster image, `AR-2108.webp`, is marked "Public domain (1880s print, Library of Congress)".